The design copy workflow in the canva-creator skill, part of Anthropic's small-business plugin, is meant for Canva Pro and Teams users. The skill's API reference says those tiers have no direct "copy template" endpoint, so it sets three steps instead:

1. List designs by name with `GET /designs?ownership=any&query={template name}`.
2. Show the top 3 to the user and get confirmation.
3. Call `POST /designs` with `asset_type` to create a blank design of the right dimensions, then describe what the user needs to update manually in Canva.